An interface prints "[Thinking...]" at the start of a thinking block, shows nothing under it while the block runs, and receives the summary once the block is done. That timing is expected when streaming summarized thinking from Claude Opus 5.6 or Claude Sonnet 5.6 on the Claude API, where each summary waits for its own thinking block to finish. The setting involved is `display: "summarized"` in the `thinking` parameter, written in Python as:

```python
thinking={"type": "adaptive", "display": "summarized"}
```